A data analyst at a grocery chain spends his mornings writing queries for colleagues who ask things like which stores sold the most bread last month. The data sits in BigQuery, and he wants to build something that lets colleagues ask in plain words.

A hands-on tutorial for Claude on Google Cloud, the offering that runs Anthropic's Claude models on Google Cloud, covers this kind of project. It shows how to connect Claude to BigQuery through Cloud API Registry. The learner then builds an agent that does three things using natural language: it discovers datasets, reads schemas, and runs SQL queries. Those steps match what the analyst now does by hand when he finds the right data, checks its structure, and writes the query. The tutorial is listed under "Training and resources" on Anthropic's Claude on Google Cloud page, behind the "View tutorial" link.